Every Monday a growth marketer rebuilds the same slides from last week's traffic and advertising numbers. She wants to ask once and have the job repeat.

The illustrative demos on Anthropic's Claude product overview page show this kind of recurring task, marked "Now standing." In one, labeled "Opus High," the user asks Claude to pull last week's web, ad and channel numbers from Amplitude and Google BigQuery every Monday, compare them to the week before, flag anything that moved more than 10%, and put it in a deck to review before it goes out. Claude builds seven PowerPoint slides, one per channel, and the task reads "Now standing: Mondays before stand-up."

A second demo keeps a running action-item list and is marked "Now standing: after every meeting this week." In both demos, the user states the recurrence in the request itself.